To avoid keeping two copies, a desktop support contractor plans to link the AWS credentials file into a folder that already holds assorted scripts, and to drop a small program that fetches credentials into the user's home folder beside it.

Each part of that plan needs changing for Claude Desktop on 3P, the desktop app configured for a third-party inference provider. The setting `inferenceBedrockAwsDir` names the folder with the AWS config and credentials. The files in it should be regular files, not links, and they should sit in a folder of their own. Any `credential_process` program should be kept where the user cannot write.

So the contractor creates a dedicated folder with real files and installs the program in a location the user can't modify. With the Bedrock Mantle provider, `inferenceBedrockAwsDir` is ignored, because Mantle uses a bearer token.